**So our IDE generates its Claude Code plugin locally, and the contents depend on which toolchain the developer picked. There's no single repo or package to point to. What do we list in the marketplace, and will people have to reinstall whenever the output changes?**

List it with a `command` plugin source. That type is meant for cases where a tool installed on the user's machine produces the plugin directory, and an IDE that renders its plugin for the selected toolchain is a typical one. The entry in `marketplace.json` holds a shell command that prints the plugin directory's absolute path.

Reinstalling isn't necessary. Claude Code runs the command when the user installs or updates the plugin, and again once per session, so users get the tool's changed output that way.